Only one thread in a Claude Managed Agents (beta) session can ask a consulted model for help with planning an approach or reviewing work, and that is the primary thread. Subagents, the agents that handle delegated tasks, don't have that option. The consulted model also never shows up when the agent calls `list_agents`, and a follow-up message sent with `send_to_agent` can't be addressed to it, because that tool is for subagents. This model is the advisor, enabled through the `advisor` setting in the agent's `multiagent` block. The platform does not treat it as a subagent, and Amazon Bedrock doesn't offer it.